The Patrick J. McGovern Foundation (PJMF) is a global philanthropy focused on AI and data for good. A Claude Enterprise customer case study profiles it as a small organization located in North America. The study covers Grant Guardian, the foundation's tool that uses Claude to standardize financial due diligence, meaning the review that grant makers do of a nonprofit's finances before awarding a grant.